```
`★ Insight ─────────────────────────────────────`
[2-3 key educational points]
`─────────────────────────────────────────────────`
```

This template, headed `★ Insight` and closed by a horizontal line, is meant to hold two or three key educational points. Claude is instructed to use it for short teaching explanations placed both before and after it writes code. The instruction arrives as extra context that a SessionStart hook, which fires when a session opens, injects into every Claude Code session. That hook belongs to Anthropic's Explanatory Output Style plugin.